**My dashboard graphs `anthropic-ratelimit-requests-remaining` from every Compliance API response as one series. The Security posture values don't line up with the rest. Bug?**

Probably not. Security posture is subject to two limits: the shared budget of 600 requests per minute per parent organization, and a lower limit belonging to that endpoint alone. Its `anthropic-ratelimit-requests-*` headers report just one of them on any given response.

If a limit refused the request, the headers describe that limit. If neither did, they describe whichever of the two has fewer requests left. A Security posture response can therefore show the endpoint-specific numbers at one moment and the shared numbers at another. Don't assume those values always represent the shared budget when you chart them.